Months after an administrator set rules for an inventory connector, the vendor's server gains a new function. One employee is asked before Claude uses it, and another is not. This follows from how **Tool policy**, the per-tool on and off list for administrator-added connectors, works in Claude for Government.

Tools that are not listed in a connector's **Tool policy**, including tools the server adds later, have no rule from the organization. When Claude uses one, the user's own choices decide whether it asks first. Setting the tool on there requires approval each time, and setting it off blocks it.

Widgets add two cautions. A tool with the **Widget tool** badge is treated as not listed while it is on. A connector's widgets can also use unlisted tools without asking the user.